As long as 24 hours can pass before an administrator's change allowing the Claude Console app in the Google Admin console takes effect for Claude Models on Google Cloud (Anthropic managed). That change is the fix for people whom Google blocks from the Claude Console. Blocked people may see an administrator's message or an option to request access, along with an error code like `admin_policy_enforced` or `access_not_configured`, on a Google page titled "Access blocked".